Building semantic search for a Claude-based retrieval-augmented generation (RAG) system on Google Cloud's Vertex AI requires a model that converts text chunks into embeddings, meaning lists of numbers that capture what the text means. Claude doesn't produce these directly, so a specialized model handles the conversion. In the Claude Academy course covering Claude on Vertex AI, the model chosen for it is `text-embedding-005`.